Request objects in a board-game rules assistant are built in one file and sent from another, all typed as `any`. The developer keeps a browser tab open just to look up what each field is called.

The Anthropic TypeScript SDK ships TypeScript definitions for all request parameters and response fields, so `any` can go. `Anthropic.MessageCreateParams` describes the request and `Anthropic.Message` describes the reply:

```typescript
const client = new Anthropic();

const params: Anthropic.MessageCreateParams = {
  max_tokens: 1024,
  messages: [{ role: "user", content: "Explain how castling works." }],
  model: "claude-opus-5-6"
};
const message: Anthropic.Message = await client.messages.create(params);
```

The lookup tab becomes less necessary too. Every method, request parameter and response field is documented in docstrings, and most modern editors display that text when the pointer hovers over the name.